At 15–20 minutes, Investigation is the longest of five phases in a science lesson for grades K–2. It follows a Launch Phenomenon of 5–10 minutes and precedes a 10-minute Sensemaking Discussion, a Model/Representation phase of 5–10 minutes and a closing Exit Ticket of 3–5 minutes. This sequence and its timings are the K–2 structure given to Claude in `references/science.md` of the `k12-lesson-plan-creation` skill in anthropics/k12-teacher-skills.